A developer in Claude Desktop's Code tab can still read `.env` even though a Claude apps gateway policy denies `Read(./.env)`, if the rule sits in the legacy settings block. The Code tab gets derived settings from that block rather than scoped rules like this one. The gateway flags the situation with a boot warning, without refusing to start, when the same policy also has a `desktop` key. The block in question is `cli`, as here:

```yaml
- match: {}
  cli:
    permissions: { deny: ["Read(./.env)"] }
  desktop: {}
```